**What comes back, and what stays, after deleting and reimporting sessions**

Other sessions, projects, and scheduled tasks survive when a user of Claude Desktop on third-party (3P) deletes only the chats or tasks that lack files and then imports a new export. Designs and slide decks contained in the new file arrive in the state they had on the old device when it was exported, provided both devices run 18.19841.0 or later. To finish, the user imports the new file and chooses **Import as my own**.